**Q: I've set `cleanupPeriodDays`. That covers the transcripts in my external session store as well, right?**

It doesn't. The `cleanupPeriodDays` setting sweeps local transcripts under `CLAUDE_CONFIG_DIR`, and that sweep runs independently of any `SessionStore` adapter you pass to the Claude Agent SDK. The copies mirrored to your backend follow only the retention that you arrange there.

The distinction matters most for runs resumed from the store. Such a run works in a temporary config directory that the SDK deletes when the run ends, so no local transcript remains for `cleanupPeriodDays` to sweep. For those runs, your store's retention rules are the sole retention in effect.